**Q: Am I remembering properly that in the Zoom Video SDK for Windows, the version call and the log export call both hand back strings, while clearing exported logs gives an error code?**

You are. `IZoomVideoSDK`, the SDK's main interface, has three utility methods in the Zoom plugin's Windows API reference in anthropics/knowledge-work-plugins:

```cpp
virtual const zchar_t* getSDKVersion() = 0;
virtual const zchar_t* exportLog() = 0;
virtual ZoomVideoSDKErrors cleanAllExportedLogs() = 0;
```

`getSDKVersion()` and `exportLog()` both return `const zchar_t*`, the same string type the SDK uses for values such as session names and tokens. `cleanAllExportedLogs()` returns `ZoomVideoSDKErrors`, the error-code type also returned by `initialize` and `cleanup`. None of the three methods takes an argument.